**Tool calls that can bypass prompts and the auto mode classifier**

The auto mode classifier, permission prompts, permission rules, and an `ask` returned by a hook can all be bypassed in Claude Code when a mod issues a tool call itself. A mod is a plugin that executes code with the installing user's permissions. Restricting one that a user installed means either blocking it from loading or handling its calls within a policy mod. The calls in question include `$.tool.call` and `$.mcp.call`.